**Worked Example: Building From One Question With Fundraise Up for Organizations**

Fundraise Up's listing for its Claude marketplace plugin, Fundraise Up for Organizations, advises users to start with a question and build from there. It says the plugin covers anything from a quick fundraising pulse check or a leadership briefing to a closer look at a single donation. The illustration below follows a fundraiser preparing such a briefing, using only abilities that Fundraise Up claims.

1. **Take the pulse.** She opens by asking how giving in this period compares with the previous one.
2. **Find the drivers.** Her next question is which campaigns, countries and traffic sources brought in the donations.
3. **Turn to the donors.** She asks who the top supporters are, then how recurring giving and retention are tracking.
4. **Check the role of AI.** Because the listing says the plugin can measure what Fundraise Up's AI features contributed and follow donations made or referred by AI assistants, she asks about both.
5. **Zoom in.** She finishes by looking closely at one donation.

The plugin's tool names show the same movement between wide and narrow views. Donations have three tools, `get_donations_stats`, `get_donations` and `get_donation`. Recurring plans follow that pattern with `get_recurring_plans_stats`, `get_recurring_plans` and `get_recurring_plan`, and supporters have `get_supporters_stats`, `get_supporters` and `get_supporter`. Alongside those nine tools sit `get_campaign` and `get_company_info`.